A solo general counsel at a software startup reads a memo that lists no patents at all. The chief executive takes the empty table as permission to ship and asks her to confirm.

She should first check whether anything was searched. The `fto-triage` skill, in the ip-legal plugin of Anthropic's claude-for-legal repository, covers the case where no patents were identified but no patent database access existed. Its recommendation is: "Formal search is the next step, not a launch decision."

Without a connected database, the analysis is limited to patents and applications that the user named or that came up in the conversation. The memo then states "No patent database search was run" and says that a structured search across the jurisdictions in scope is required before anyone relies on the triage for a launch decision. The skill never concludes that a product is clear to launch.